Kwame manages a small team at a manufacturing firm and asks which account an automated job is acting as once it swaps its identity token for Anthropic access.

The `anthropic_federation_rules` data source in the Anthropic Terraform provider (public beta) answers through each federation rule's `target` attribute, which describes what the rule targets. The provider's documentation says to check the target's `type` before reading its other fields. Tokens minted via a rule whose target type is `service_account` act as that service account. The nested `target.service_account` has two fields: `service_account_id`, the tagged ID of the service account to mint tokens for, and `service_account_name`, its display name at read time, which is ignored on writes.

```hcl
data "anthropic_federation_rules" "all" {}

output "targets" {
  value = { for r in data.anthropic_federation_rules.all.items :
    r.id => r.target }
}
```